README.md is a file that every Cowork plugin should include, according to Anthropic's create-cowork-plugin skill. It has five parts. Overview says what the plugin does. Components lists the skills, agents, hooks and MCP servers. Setup covers any required environment variables or configuration. Usage explains how to trigger each skill. Customization mentions `CONNECTORS.md`, the file that explains tool-category placeholders, if the plugin has one.